While wiring up a warehouse shift-scheduling agent on Claude Haiku 5.5 (`claude-haiku-5-5`), a developer hunts for a switch that makes Claude reconsider after each roster lookup. An old internal snippet suggests that a special header is involved.

No switch is needed. Reasoning between tool calls is called interleaved thinking, and on the Claude API it comes automatically with adaptive thinking, the mode in which Claude determines when and how much to think. Claude Haiku 5.5 uses adaptive thinking whenever the `thinking` parameter is omitted, so a plain request with `tools` already interleaves. The header in the snippet, `interleaved-thinking-2025-05-14`, belongs to manual extended thinking, which returns a 400 error on Claude 4.7 and later models.

Depth is steered with effort, for example `output_config: {"effort": "medium"}`. Claude can still skip thinking when a request doesn't need it, so code should pick blocks by `type`.